Skipping the upload step is possible when skills already live in your code base. In the Claude Managed Agents beta, you commit them under `.claude/skills` at the top level of a GitHub repository and leave the agent's `skills` array untouched. The session-start scan turns every skill in that folder into one the agent can use. What triggers the scan is mounting the repository on a cloud sandbox session through the `github_repository` resource. Because the platform applies no review step to what it loads, untrusted repositories should never be mounted.